A nonprofit's sole IT staffer is planning to add Claude to everyone's mailbox and needs to know whose approval to line up, and at what point in the process.

Deploying Claude for Outlook through the `claude-for-msft-365-install` setup requires Microsoft Graph admin consent. A Global Admin opens one URL and clicks Accept. The plugin's consent command is:

```
/claude-for-msft-365-install:consent
```

The setup wizard, `/claude-for-msft-365-install:setup`, handles consent before generating the manifest, so that Claude can ask which app the organization uses. With Anthropic's app, no `graph_client_id` is needed. With the organization's own Entra app, the wizard captures `graph_client_id`. The staffer should therefore arrange for a Global Admin before the manifest step and know which of the two apps applies.